# Decision Guide: Does an MCP Server Need MCP Apps?

MCP Apps is the Model Context Protocol (MCP) extension through which servers deliver interactive user interfaces to hosts, meaning the applications that present those interfaces. It comes from SEP-1865, an Extensions Track proposal created on 2025-11-21 that follows SEP-1724's approach to extensions and has reached Final status. The questions below help a server developer decide whether it applies.

**Is plain text or structured data enough for the use case?**
If so, the problem MCP Apps targets does not arise. SEP-1865 was motivated by use cases that require visual presentation and interactivity beyond text and structured data, which were blocked because MCP offered servers no standardized way to deliver rich interfaces.

**How does it relate to OpenAI's Apps SDK?**
The Apps SDK launched in November 2025 and enables rich, interactive applications inside ChatGPT, using MCP as its backbone. SEP-1865 treated it as evidence of demand for rich UI in conversational AI interfaces.

**Is an open standard the goal?**
MCP Apps was designed as one. It unifies the approaches pioneered by the Apps SDK and by MCP-UI, a community project for MCP apps built on UI resources. Both architectures significantly shaped the specification.

**Is MCP Apps required, and is it available automatically?**
Neither is the case. The extension is optional and backwards-compatible. It must be negotiated explicitly between client and server through the extension capabilities mechanism, so a developer cannot presume support merely because both sides speak MCP.

A server whose features need interactive visual presentation fits MCP Apps, on the condition that the client negotiates the extension.